An incident template at a furniture maker has a required "responsible administrator" field, and the ticket bot refuses to file without a name. This morning one Claude Enterprise security control turned up with a different result, and every administrator says they changed nothing.

They can all be right. The bot reads the Compliance API Security posture endpoint, `GET /v1/compliance/organizations/{organization_id}/security_posture`, which evaluates every control afresh on each call. When Anthropic changes a recommended value, the organization's result can change even though no setting did. An end date arriving can have the same effect.

The developer should make the name field optional and stop treating a changed result as proof of an edit. Attaching yesterday's and today's entries for the control, including `current_value`, `desired_state`, `status`, and `rating`, gives the reader something to compare. The bot has to save yesterday's response itself, because a call stores no result.